Sections one and two of a preserved-thinking migration report set the stage for a Claude API integration on a model such as Claude Sonnet 5.5, where editing earlier turns invalidates later `thinking` blocks. Section one states the assumptions: scope, traffic classes, platform and model, enforcement status and quality bar. Section two is the baseline. It reports what share of conversations contain a break, the median and range of the turn where the first break occurs, and the replayed-thinking coverage of the measured slice of conversations.